**Q: I already wrote custom skills and uploaded them to my workspace. Do I need to rewrite them in another format to load them from GitHub?**

There's nothing to convert. Claude Managed Agents (beta) uses one `SKILL.md` format for both routes. A custom skill is a directory holding `SKILL.md` plus any supporting files, and a repository skill follows that same format. The difference is delivery. An uploaded skill gets a `skill_*` ID that you list in the agent's `skills` array. A repository skill sits at `.claude/skills/<skill-name>/SKILL.md` in the repository root and is discovered at session start, once the session mounts the repository through a `github_repository` resource.